An engineer at a 3D-printing shop is writing a tool that reconstructs, step by step, how an agent run unfolded, including the reasoning behind each move. The plan is to feed it Claude Enterprise session transcripts from the Compliance API and treat them as the whole story.

Transcripts carry user prompts, assistant responses, and tool calls and results, but the tool has to allow for gaps:

- A local transcript, from a user's machine, shows what Claude was asked to do and what it returned. It is not a record of what occurred on the device.
- A remote transcript, from the cloud, leaves out some messages that Claude received, and a message with the `user` role did not necessarily come from a person.
- Thinking blocks are absent from both kinds, so the reasoning panel has none to display.